**Q: Claude Code chat panel in VS Code freezes while loading a conversation. Sometimes it says `Something went wrong`. Fix?**

Reload the window. Open the Command Palette with `Cmd+Shift+P` (Mac) or `Ctrl+Shift+P` (Windows/Linux) and run **Developer: Reload Window**. The same step covers both symptoms, the frozen chat panel and the `Something went wrong` message during loading.

On version 2.1.301 or later of the Claude Code VS Code extension, a new chat opens after the conversation fails to load twice. If you then see a notice containing `was not reopened`, the original conversation is unchanged, and clicking **Open it anyway** tries to open it again.